**`tool_use` blocks can hold guessed values**

A `tool_use` block is the structured tool call that Claude returns in a Claude API response, and its `input` can contain values that the user never supplied. Take a `get_weather` tool that requires `location`. Asked only "What's the weather?", Claude, particularly the Claude Sonnet family (no specific version is singled out), might return:

```json
{
  "type": "tool_use",
  "id": "toolu_01A09q90qw90lq917835lq9",
  "name": "get_weather",
  "input": { "location": "New York, NY", "unit": "fahrenheit" }
}
```

The behavior is not guaranteed, especially with more ambiguous prompts and with less capable models.